**Q: We manage Claude for M365 from the Enterprise Admin Console and use our own model provider. Doesn't that mean no Claude account identifiers are involved?**

That assumption is wrong. When the add-in is managed from the Enterprise Admin Console, members sign in with a Claude account. Three kinds of data carry the identifiers that apply to a Claude account sign-in: feature-flag requests, usage events, and the session records that Sentry keeps, which count sessions and crashes.

Model requests are treated differently: the identifiers on these members' model requests include no account ID and no email address. The organization's setting that turns off third-party analytics does not apply to these members.